**Does a newly created API key belong to a workspace or to the organization?**

A created API key belongs either to a single workspace or, if it is identity-linked and has no workspace, to the whole organization. The Claude Compliance API writes the first case as `{"type": "workspace", "workspace_id": "wrkspc_..."}`, and a key in the default workspace still gets its workspace ID. The second case is written as `{"type": "organization"}`. In `GET /v1/compliance/activities`, this value is the optional `scope` field on `platform_api_key_created`, and it can be missing from entries that were recorded before the field existed.